A ✓ beside an integration is supposed to mean that a test call worked, for instance a list or search through a simple MCP tool that returned successfully. An entry in `.mcp.json` shows only that a connector is available, which is a different thing from a connector that is responding and therefore connected. Because mixing up the two is said to destroy trust, Claude is forbidden to award the mark from configuration by itself. The rule is set by the cold-start-interview skill in the law-student plugin of Anthropic's claude-for-legal repository.